Marco runs a bicycle shop. A regular of many years wants money back on a purchase far past the return period, and Marco wants to refuse without losing him.

Anthropic's Small Business plugin, in the GitHub repository anthropics/knowledge-work-plugins, addresses this case in its ticket-deflector skill. The skill includes a worked reference example, `deny-refund-request.md`, built around a made-up customer named Deb Whitaker. She demands a refund on a stand mixer bought fourteen months earlier, while the written policy allows returns for 60 days. The mixer is still under a two-year manufacturer warranty.

The example calls this "the harder case": the reply says no and still has to keep the customer. Its approach is to decline the refund, offer an alternative remedy (here, a warranty claim the business files for her), and show the owner the draft before anything is sent.